The "prestige proxy" is a failure mode named in the hiring-screener skill of Anthropic's small-business plugin. It refers to letting signals like school name, resume polish and job-title inflation stand in for ability. According to the skill, those signals track money and schooling far more than they track competence in the work. The skill adds that in the trades particularly, the best candidate frequently has the worst-looking document.